**Where to find Zoom's 53 webinar operations**

Fifty-three endpoint operations cover webinars in the Zoom Meetings API, more than fall under any other of its 19 tags. A developer looking them up in Anthropic's knowledge-work-plugins repository on GitHub finds them under the Webinars tag of `skills/rest-api/references/meetings.md`, a file in the partner-built Zoom plugin. To call one, append its path to `https://api.zoom.us/v2`. The file's own advice is to check each operation's page on the Zoom API Hub for its exact scopes before writing the implementation.